Picture a paragraph that Claude wrote before a turn paused. It was counted as output when generated, and it never adds to `output_tokens` a second time. If the model sees that paragraph on the request that continues the turn, however, the paragraph is billed there as input. Developers using Resumable Messages, currently in beta, should expect this input charge for earlier output on resuming requests.